**Q: I'm passing my avatar plus product shots to nano-banana-2 through QuickDesign, but the output is a brand-new, AI-looking picture instead of my selfie with the product added. My prompt starts "Compose a vertical 9:16 frame..." Any ideas?**

The opening verb is the problem. According to the QuickDesign skill, a compose-style opening such as "Compose a vertical 9:16 frame..." makes nano-banana-2 regenerate a fresh, AI-looking image instead of editing the avatar. This happens even when multiple references are attached. For UGC (user-generated content) work, the skill advises edit-style verbs that name the avatar by its label:

```
Edit @Image1: add ...
```

Here `@Image1` is the first `--reference-image`, your avatar photo. The product photos keep their own labels, `@Image2` and onward, and the rest of the prompt refers to them that way.